**I keep local copies of my memory store's documents and want to know when one has changed. I figured I'd have to download all the text from the Claude API each time and compare. Is there a lighter way?**

You don't need the text to spot a change. Each memory returned by List Memories (`GET /v1/memory_stores/{memory_store_id}/memories`, beta) always has `content_size_bytes` and `content_sha256` set. That holds even with the default `view=basic`, where `content` itself is `null`.

Save each memory's `content_sha256` and `content_size_bytes` next to its `id`, list the store again later with the basic view, and compare the values. Fetch the content only for the memories that differ. Staying on `basic` also lets you use a `limit` of up to 100 items per page, while `view=full` caps a page at 20.